A clinic administrator watches staff spend their afternoons reading patient records by hand, and she wonders how the small software vendors pitching her can deliver anything quickly. Zach Rosen, CEO and Co-Founder of Brellium, gives one vendor's answer on Anthropic's Claude healthcare solutions page. He says Claude lets Brellium "punch way above our weight in healthcare AI" and names three ways. Claude powers Brellium's clinical extraction engine, it cuts implementation timelines, and it gives the company's GTM (go-to-market) team dev-level capabilities. Rosen connects that build speed directly to the administrator's problem: "The faster we build, the faster clinics get out of manual chart review and back to patients." These are Rosen's claims about his own company's use of Claude.